A front-end developer at a small online shop keeps merging changes that pass code review and then break something visible in the browser. She wants the app itself to be run and checked each time someone proposes a change.

Qlane, a plugin listed in the Claude marketplace, is aimed at this need. Its listing describes it as "AI QA that runs your app in a browser on every pull request." QA stands for quality assurance, the work of checking that software behaves correctly. According to the listing, the plugin lets a developer do three things: set up a test target, read what Qlane found on a pull request, and plan tests for a local diff, meaning changes on the developer's own machine. She can add it from the Qlane page in the marketplace through the "Add to Claude" link.